**Connector tools set to `ask` in cloud scheduled tasks**

`ask` is a restriction an organization can set on a connector tool, where connectors are the claude.ai MCP integrations on an account. When a tool carries that setting, a Claude Code cloud scheduled task (formerly a routine, in research preview) can run without the tool instead of waiting for your approval. If the task depends on that tool, ask an Owner to remove the `ask` restriction.